**My API key is already in `ANTHROPIC_API_KEY`. I'd love a tiny script that asks Claude something and prints only the words of the answer.**

With the Anthropic Python SDK, call `client.messages.create` and give it three arguments: `model`, `max_tokens`, and `messages`, a list of dictionaries that each have a `role` and a `content`.

```python
import anthropic

client = anthropic.Anthropic()

response = client.messages.create(
    model="claude-opus-5-6",
    max_tokens=16000,
    messages=[
        {"role": "user", "content": "What is the capital of France?"}
    ]
)
for block in response.content:
    if block.type == "text":
        print(block.text)
```

The constructor finds your key in the environment. The loop exists because `response.content` is a list of content blocks, and text is only one of the possible kinds. Testing `block.type == "text"` first means `block.text` is read only from text blocks.